A user may know the name of a law, regulation or supervisory document and need its provisions on one point. Another may have only a ruling's citation and want the court's holding, while a third can describe a question but has yet to learn which legislation and case law apply. All three requests can be phrased in natural language and answered through Aptus.AI - NextOS, a legal research plugin in the Claude marketplace.